**`budget_tokens` and caching**

The number in `budget_tokens` does more than fix the thinking budget for extended thinking on the Claude API: it also counts as part of the cached prompt. Any change to it makes cached messages miss, and cache hits drop to zero. For example, going from 2,048 on one turn to 4,096 on the next causes the miss. Pick one value and hold it for the whole conversation.